A `/v1/messages` request that includes the `code_execution` tool so that Claude's code can call your functions has no HIPAA eligibility. It has no zero data retention (ZDR) eligibility either, since it depends on code execution containers where data can be kept for as long as 30 days. The Claude Platform feature behind such a request is programmatic tool calling, and these two exclusions belong in any review of how it handles data.